**`agent.thread_context_compacted` event (List Events, Amazon Bedrock, beta)**

`agent.thread_context_compacted` indicates that context compaction, meaning summarization, occurred during a Managed Agents session on Amazon Bedrock. The event has `type`, `id` and `processed_at`, and `processed_at` is the date-time at which the compaction was processed. An event returned by List Events looks like this:

```json
{
  "type": "agent.thread_context_compacted",
  "id": "sevt_01abcdefghijkmnopqrstuvw",
  "processed_at": "2025-01-15T11:05:00Z"
}
```